PowerPoint (By Anthropic) is an extension listed in the Claude marketplace on claude.com. It allows Claude to interact with Microsoft PowerPoint on macOS, and the listing sums it up in one line: "Control Microsoft PowerPoint with AppleScript automation". The extension enables three kinds of work, which are presentation creation, slide management and content editing. macOS is the operating system named for it.